**What happens on `switch` in the ai-governance-legal matter workspace if I mistype the slug?**

The matter-workspace skill in Anthropic's claude-for-legal repository makes an existence check the first step of `/ai-governance-legal:matter-workspace switch <slug>`. Claude is told to confirm that `matters/<slug>/matter.md` is there, and if it isn't, to offer `/ai-governance-legal:matter-workspace new <slug>` instead. When the file does exist, Claude edits the `Active matter:` line in the practice-level CLAUDE.md so that it reads `Active matter: <slug>`. The last step is to display the summary from that matter's `matter.md`, which lets you confirm that you are on the right matter.